`claude plugin eval` works with Claude Code on Amazon Bedrock, Google Cloud's Agent Platform, or Microsoft Foundry. Each eval run inherits its provider variables from the shell that launched the command. On those platforms, start the suite from a shell that exports the same provider variables that your normal Claude Code sessions use.